**Our translation worker is prompted "translate this and return it to the coordinator." Previews are enabled on its thread, and nothing streams. What did we miss?**

The prompt is the likely cause. In Claude Managed Agents (beta), the `event_deltas[]` opt-in previews only plain assistant text. A subagent's reply to its coordinator rides the `agent.thread_message_sent` event, which is never previewed, so a worker that does nothing except report back emits no deltas even when the opt-in and thread are correct.

Reorder its instructions so the answer appears in its own thread first:

```
Write the full translation as a plain assistant message in your own thread.
After that, report to the coordinator.
```

The plain message then previews on that thread's stream, and the report follows without a preview.